Amara works at a private equity fund and has spent two evenings copying revenue figures, customer names, and contract clauses out of a seller's documents into her own spreadsheet. The due diligence data pack creation Skill in Claude for Financial Services replaces that manual work. It processes data room documents, such as CIMs and offering memorandums, into structured Excel data packs with financials, customer lists, and contract terms.

She gets a standardized financial data pack with historical and projected financials, an executive summary highlighting key investment metrics, and normalized data ready for comps analysis and modeling. The suggested data sources are due diligence and CIM documents kept in SharePoint or Egnyte. Amara should trace the numbers that matter back to their source documents before sharing the pack. The Skill is in research preview for Claude for Financial Services users admitted through the waitlist.